After closing on a warehouse, a logistics company learns that the seller knew the roof leaked and said nothing. Its in-house counsel wants to organize the evidence around what the company has to prove. The matching template in the claim-chart skill of Anthropic's litigation-legal plugin is fraudulent concealment, which has five baseline elements:

1. Concealment or suppression of a material fact
2. Defendant had a duty to disclose
3. Intent to defraud (concealing with purpose of inducing reliance)
4. Plaintiff was unaware and would not have acted as it did with knowledge
5. Damages

Silence about the roof therefore has to be paired with a duty to disclose. These elements are a starting point and not the controlling law. The jurisdiction's pattern jury instruction or governing statute controls, and the list should be confirmed and edited before evidence is mapped to it.